Choosing HTML as a document format in Anthropic's Small Business plugin does not cancel every file. Files that were produced purely as a courtesy format go away, but any file demanded by the mechanism that handles the document is still made. The plugin's document format file calls this distinction its whole point and puts it in one line: "preference decides the courtesy copy; a genuine external requirement is never optional." That principle is the file's override rule.